**Q: I run operations for a branch network. I figured Anthropic's finance material on Claude was all about investment bankers. Nothing there for us?**

Retail and commercial banking is covered as its own sector in Anthropic's guide "Claude for the financial industry." The guide observes that these teams spend the majority of their time on documents that follow standard formats, and says Claude can reduce turnaround times for underwriting and improve coverage ratios. Its illustrative, non-exhaustive use cases are branch P&L (profit and loss) reporting, branch policy and procedure lookup for frontline staff, and deal origination pitches. The first two apply directly to branch operations.